The safe upgrade checklist for Rivet, found in the rivet-sdk skill of the Zoom plugin for Claude, opens with three steps. It asks the developer to pin both the current and the target `@zoom/rivet` versions. Next comes a comparison of TypeDoc module pages, looking for changed constructor options and endpoints. The third step is to validate the event names and payload fields that the app's handlers use. The partner-built plugin is published in anthropics/knowledge-work-plugins.